**My moderation prompt for Claude is written. What does the actual API call look like in the Python SDK?**

Anthropic's content moderation examples send it with `client.messages.create` and three arguments:

```python
client = anthropic.Anthropic()

response = client.messages.create(
    model="claude-haiku-4-5-20251001",
    max_tokens=200,
    messages=[{"role": "user", "content": assessment_prompt}],
)
```

The model `claude-haiku-4-5-20251001` is a Haiku model, picked in the examples to keep costs lower. The value `max_tokens=200` is used for both the yes/no function `moderate_message` and the scoring function `assess_risk_level`. The `messages` list holds a single `"user"` turn, and its content is the entire assessment prompt: the instructions, the message being checked, the unsafe categories and the required JSON format, all in the one string `assessment_prompt`.